**What does Inscribe actually do with Claude?**

Inscribe is a small financial services company based in North America, and it uses Claude through the Claude Platform to power what it calls AI Risk Agents. These agents automate three kinds of work for banks and fintechs: detecting fraud, verifying documents, and analyzing risk. Claude drives this suite of agents, so Inscribe's clients are the financial institutions that use the agents in their own risk management processes. Anthropic's customer case study on Inscribe lists the company under the financial services industry and names the Claude Platform as the product it uses.